**Q: On rollout day, people who have never logged in see `Too many attempts` on our Claude apps gateway's `/device` page. How?**

They hit the gateway's per-IP sign-in rate limit while sharing an address. Claude Code's `/login` reports it as `The gateway is limiting sign-in attempts right now`, or `Request failed with status code 429` on older versions. Either `listen.trusted_proxies` doesn't cover your load balancer, so everyone appears as its address, or many developers leave through one NAT or VPN egress address. Audit events with `result: rate_limited` will show one or a few repeated `client_ip` values.

Order matters for the fix. First list the load balancer in `listen.trusted_proxies` if it belongs there. Raise `rate_limits` afterward if developers still share addresses.